**Q: Android, embedded Zoom meeting. How do I show users an indicator when AI Companion is on?**

The Zoom plugin's meeting-sdk reference (anthropics/knowledge-work-plugins) gives this Java pattern for the Zoom Meeting SDK:

```java
public void updateAICompanionUI() {
    InMeetingAICompanionController aiController = getAIController();
    
    if (aiController.isAICompanionEnabled()) {
        aiIndicator.setVisibility(View.VISIBLE);
        
        if (aiController.isFeatureAvailable(AICompanionFeature.SMART_SUMMARY)) {
            summaryBadge.setVisibility(View.VISIBLE);
        }
    } else {
        aiIndicator.setVisibility(View.GONE);
    }
}
```

There are two nested checks on the `InMeetingAICompanionController`. When `isAICompanionEnabled()` returns true, the AI indicator is set to `View.VISIBLE`. Inside that branch, a separate summary badge is also shown if Smart Summary, the feature that auto-generates a meeting summary, is available. When AI Companion isn't enabled, the indicator is set to `View.GONE`. That `else` branch touches only `aiIndicator` and does not change `summaryBadge`.